**Can't I just knock a fixed few points off every score in Anthropic's cost benchmarks to correct for training contamination?**

A flat correction doesn't work. When a benchmark is public, a model might have seen its tasks in training, and Anthropic's "Optimizing for cost and intelligence" guide notes that this can raise scores and change costs by different amounts for different Claude models and settings. One model at one effort level could be lifted more than another configuration, and the cost figures can move as well as the scores. Subtracting the same number everywhere would leave the gaps between configurations exactly as they were, including any part caused by exposure. Confirm the comparison you care about on your own tasks instead.